**How do we buy Zoom Agentic Search, and does our current Anthropic commitment count toward it?**

Zoom Agentic Search, an AI enterprise search product powered by Claude, is available through the Claude Marketplace. An organization that has an existing Anthropic commitment can apply that commitment to the purchase. The Marketplace listing carries a "Request to buy" option, and it also invites prospective buyers to get in touch: "Contact our team to find the right path for your organization." The option to apply a commitment depends on your organization already having one with Anthropic.